A script that exports an orchestra manager's agent notes crashes partway through the results. It assumes that every item returned is a document, and it also pulls notes for all concerts when only the spring tour is wanted.

The notes live in a Claude Managed Agents (beta) memory store, where each memory is a text document at a `path`. ListMemories enumerates them:

```http
GET /v1/memory_stores/{memory_store_id}/memories
anthropic-beta: agent-memory-2026-07-22
```

Its results come in two types, `Memory` and `MemoryPrefix`. The export script has to handle both and treat only `Memory` items as documents.

Two filters are available, `path_prefix` and `depth`. Setting `path_prefix` to the start that the spring-tour paths share limits the listing to those notes. To get the text in the same response, the script passes `view: "full"`, which populates `content`.